**Keeping an unknown repository's instructions out of the agent's context**

Someone who has just cloned an open-source project may not have any basis for trusting it, yet the repository can contain skills that an agent would discover when it scans the working directory. Loading them automatically would let the repository put instructions into the agent's context without the user noticing. Builders adding Agent Skills support can prevent this by holding back the repository's skills until the user marks that folder as trusted. This safeguard, worth considering for any project-level skill loading, is the trust check.